Curious how an agent had divided up a survey of competitor prices, the developer of a garden-supply shop's pricing tool tried to reconstruct the plan from helper logs. Asking is simpler. With dynamic workflows in Claude Managed Agents (beta), the agent writes a workflow, a program that runs many agents and combines what they return, and it can show that program on request.

Timing comes first: the run must have ended, which `workflow_run.status_ended` reports, and the session must be `idle`. The tool then sends a `user.message` with text like this:

```text
Print the workflow that you started the run with, word for word, in one code block. Do not start another run.
```

The message has two parts. The first asks for the exact program in a single code block, and the second tells the agent not to launch the price survey again.